Each branch that a scheduled or manual scan runs on needs its own entry of the form `<subject>:ref:refs/heads/<branch>`, and pull request reviews need `<subject>:pull_request`, where `<subject>` is the repository's OIDC subject. These complete strings are called full subjects. Amazon Bedrock and Foundry are the providers that match on them when they authenticate the Claude Security Plugin's GitHub Action.